Three product values, and no others, appear when plugin activity is broken down by product in the Claude organization Analytics API: `cowork`, `claude_code` and `chat_cowork_unified`. The restriction is stated for the plugin activity endpoint, whose `AnalyticsPluginActivity` rows report daily installs and invocations per plugin. A caller obtains this product breakdown by sending the grouping parameter `group_by[]=product`.